**Q: New hire here, and I'm still figuring out who reports to whom. What kind of info about coworkers can Claude pull up through the UKG Bryte plugin?**

UKG Bryte, the Claude marketplace plugin that connects to an organization's UKG HR and workforce data, can read several kinds of people data. It covers the employee directory, employment details, work locations and work email addresses. For the structure of the company, it reads reporting lines, team rosters and org charts, which are the records that answer who reports to whom and who belongs to which team. All of this is read through your own UKG sign-in, so the results include only what your UKG permissions let you see.